**A day-long data analysis session on Claude Fable 5.1, as a timeline**

An analyst's tool talks to Claude Fable 5.1 through the Claude API. The model has preserved thinking, so each thinking block relies on the conversation before it, and a request whose earlier content changed can fail the prefix check with a 400 error.

**09:00.** The tool attaches two files. An archived quarterly report never changes, so it goes by signed URL. A sales export is overwritten every hour at the same address, so the tool avoids the URL and sends the export as base64; a `file_id` would serve equally well. This choice is made now, on the first request.

**10:00.** The export at the storage address is overwritten. Nothing breaks, because the conversation carries the 09:00 data itself. Had the export gone by URL, the API would now fetch different bytes.

**11:30.** The report's signed URL expires, and the tool issues a new one. The URL string differs, yet the API compares fetched bytes, and the report is the same file. The renewal is safe.

**15:00.** The history is long, so the tool's own code replaces the morning's turns with a summary and keeps the afternoon's. This one does matter. The afternoon thinking came after messages that are now gone, so it no longer passes the prefix check.

**15:01.** The tool removes the thinking from the afternoon turns; sending `"drop_block"` was the other option. Claude Fable 5.1 still reads those turns, just without their thinking, and the session continues.